**Q: Renames, permission changes, binaries: how do they show up in a Claude Security patch note?**

In the Claude Security plugin for Claude Code, each written patch comes with an `F<n>.md` note (`F<n>` is the finding id, such as `F1`), and that note includes a diffstat, the listing of files the patch changes. The diffstat handles each of your three cases in its own way. A renamed file is shown as `old => new`. When a file's permissions change, the change is named beside that file's path. A binary file is sized as `(binary)`. The script `patch_artifacts.py` renders the note into `<report dir>/patches/`.